Retirement and deprecation touched different early models on the Claude Platform around the turn of 2025. The deprecation announcement of January 21, 2025, covered three models, namely Claude Sonnet 3, Claude 2.1, and Claude 2. The retirement came earlier, on November 6, 2024, and the models it applied to were Claude 1 and the Instant models.